Hana, a release manager at a game studio, is setting up automated pull request reviews. The reviewer needs to see what changed, and she would rather not grant it every git command just for that.

The PR code review example in the Claude Code Base Action README takes this narrower route. The base action runs Claude Code in GitHub Actions, and its `claude_args` input carries `--allowedTools`, the list of tools Claude may use. Many of the README's other examples use the pattern `Bash(git:*)`, which covers git commands broadly. The review example names two exact Bash commands instead:

```yaml
claude_args: '--allowedTools "Bash(git diff --name-only HEAD~1),Bash(git diff HEAD~1),Read,Glob,Grep,Write"'
```

The two permitted commands are `git diff --name-only HEAD~1` and `git diff HEAD~1`. The list also includes the `Read`, `Glob`, `Grep` and `Write` tools. Hana copies the line into her review step.